Claude for Financial Services, Anthropic's offering for banks, insurers, asset and wealth managers, and fintech firms, covers several kinds of finance team work. Teams can use it for due diligence, market research, competitive benchmarking, financial modeling with audit trails, and drafting investment memos and pitch decks. Anthropic describes one division of labor for all of these: Claude does the assembly, and the professional keeps control of the judgment calls.